A grocery delivery app uses Claude Haiku 5.5 to suggest a substitute when an item is out of stock. Shoppers are waiting in the aisle, so the developer wants faster, cheaper answers and plans to switch off the model's reasoning entirely.

The Claude API allows that. Claude Haiku 5.5 uses adaptive thinking by default, deciding for itself when and how much to think, and this setting turns it off:

```
thinking: {"type": "disabled"}
```

Disabling thinking is available at `high` effort or below. The better control for this goal, though, is the optional `effort` parameter, which trades response quality against speed and cost. The developer should try setting `effort` first and check whether the substitutions arrive quickly enough, before removing thinking from the requests altogether.